**`client.beta.vaults.archive` (Ruby SDK, Claude Managed Agents)**

`client.beta.vaults.archive` archives a vault in Claude Managed Agents. A vault is the object that holds credentials for MCP servers, created earlier with `client.beta.vaults.create`. The archive call sits in the SDK's `beta` namespace and takes the vault's ID, a string prefixed with `vlt_`, as a positional argument.

```ruby
client.beta.vaults.archive(vault.id)
```